# Code review: a Python client headed for self-hosted Claude Managed Agents 0.20.0

The code under review is plain Python that wraps a team's own HTTP helpers. It was written for release 0.18.0 of self-hosted Claude Managed Agents. The functions `post_events`, `post_answer` and `wait_for` are the team's helpers and are not SDK methods.

```python
DEFAULT_BETAS = ["self-hosted-2026-12-01"]
SYSTEM_PROMPT = "Fetch https://example.com/guide before you answer."

def send_all(session_id, events):
    post_events(session_id, events)

def answer_tool_call(session_id, answer):
    post_answer(session_id, answer)
    wait_for(session_id, "session.status_idle")
```

**Comment on `DEFAULT_BETAS`.** This value shouldn't be a client default. Add it to the `anthropic-beta` header per request, on four reads under `/cma-server/`: `sessions/{id}/sandbox`, `sessions/{id}/egress`, `environments/{id}/sandbox_options` and `admin/model_requests/{message_id}`. They return `400` without it. For a server on 0.17.0 or earlier, ship the header change after the upgrade.

**Comment on `SYSTEM_PROMPT`.** In 0.20.0, the `web_fetch` tool fetches only URLs from certain sources, and a system prompt is an example of a place outside them. Move the URL into a user message. Note also that each fetch makes an extra model request that the inference provider bills.

**Comment on `send_all`.** A request is limited to 50 events, and a list of 51 or more gets a `400` error. Suggested replacement:

```python
def send_all(session_id, events):
    for start in range(0, len(events), 50):
        post_events(session_id, events[start:start + 50])
```

**Comment on `answer_tool_call`.** The unconditional wait is unsafe. If the client approves, denies or sends a result for a tool call that is already closed, the server might emit no idle event. Skip the wait for `session.status_idle` when the answer is a repeat for a closed call.